**Catching skill problems while the files are still local**

Unclear instructions, a misleading description, a missing file, and invalid frontmatter can all be found before a custom skill reaches Claude. Each has its own check. For the instructions, review `SKILL.md` for clarity. For the `description` field, ask whether it accurately says when Claude should use the skill. For references, make sure each file mentioned is really present. For the YAML frontmatter that opens `SKILL.md`, run a validation. Together these four steps make up the checks to finish before uploading the skill's ZIP.